**Q: I've used threshold compaction, where I append the block and the API discards the old messages. Same handling for on-demand compaction, I assume?**

The handling is reversed. On the Claude API, a threshold compaction block follows the messages it summarizes, and the API drops those messages for you. With on-demand compaction (beta header `compact-2026-09-04`, requested with `compaction: {"type": "summarize"}`), the block goes first in `messages`, and removing the summarized messages is your application's job.

Code written for threshold compaction therefore breaks here. Appending an on-demand block after the old history leaves summarized messages in front of it, which returns a 400 error, `compaction_block_misplaced`. Replace the messages you sent with the returned assistant message.